# Troubleshooting Redacted Memory Versions in the Claude API (Beta)

A memory version is one entry in the history of a memory in a Claude API memory store. These entries cover surprises that come up around the beta Redact a Memory Version endpoint.

**A redacted version can still be retrieved.** This is expected. Retrieval of a redacted version succeeds, so code that waits for a failed request as proof of redaction will not see one. What changes is the data: `content`, `path`, `content_size_bytes` and `content_sha256` all come back as `null`.

**A history viewer breaks on an empty `path` or `content`.** The viewer has probably met a redacted version. Allow `null` in the four fields above, and test `redacted_at` on the `BetaManagedAgentsMemoryVersion` object, which is the field that tells whether redaction took place.

**Versions remain after the memory was deleted.** Versions are owned by the memory store, and they outlive the memory that they describe. Each one is retained for at least the version retention period after it was written, unless the store itself is deleted.

**A parser rejects fields in the redact response.** Compare the parser with the thirteen fields in the endpoint's example 200 response. Three are identifiers: `id`, `memory_id` and `memory_store_id`. Two classify the entry: `type`, which is `"memory_version"`, and `operation`, whose example value is `"created"`. Four describe the data: `content`, `content_sha256`, `content_size_bytes` and `path`. The last four record timing and authorship: `created_at`, `created_by`, `redacted_at` and `redacted_by`.